A cleaning-company manager, Lena, prefers viewing everything as a page. This week she has one document to send for electronic signature and one ad for a hiring site that takes only uploads. She asks whether she will have something to attach.

She will in both cases. The document format file in Anthropic's Small Business plugin names two situations where a real file is produced despite an HTML-only preference. The first is e-signature routing through DocuSign, which needs an actual document to attach. The file supplies a one-line explanation for Claude to give: "This one still needs a real file for DocuSign — making the .docx for that, the page is still there to review first."

The second is a destination that only accepts a file, such as a job board's upload field or a funder portal's submission format. The destination's requirement wins, and Claude is told to state it plainly, once.